The company-wide rule says no downloads from remote servers, yet a video producer's Mac keeps pulling large renders from the render host. The administrator set `none` centrally and can't see why one machine ignores it.

She set Claude Desktop's `remoteFileDownloads` key (5.1231.0 or later), which governs downloads from SSH hosts and WSL Code sessions, in the Enterprise Admin Console. The console's value applies with one exception: a device whose profile or policy contains only app-behavior keys and holds `remoteFileDownloads`. There the profile's value wins. Inference provider and bootstrap keys aren't app-behavior keys.

The producer's Mac has such a profile, set to `all`. She changes the value in that profile to `none`. Even then, `none` isn't a security boundary: users can still open the files in Claude Desktop, and Claude can still read them.